Consider a security lead at an organization where Claude Code is already in use, yet handoffs, reviews, and approval gates move only at human speed. That person, along with platform and engineering leads in the same position, is the audience for a Claude Academy course on the software development lifecycle (SDLC). The course is called "The AI-native SDLC playbook".